**Using a camera overlay during a Zoom immersive presentation**

A name tag or branding overlay on a user's own video does not have to stop while a canvas of full-width participant tiles is on screen. The overlay is what the Zoom Apps SDK's Layers API calls Camera mode, and the tile canvas is Presentation mode. Among the constraints listed in the Zoom plugin's Layers API reference in anthropics/knowledge-work-plugins is the statement that Camera mode and Presentation mode can run at the same time.